**Worked example: finishing a technical spec with the doc-coauthoring skill**

Suppose an engineer is writing a five-section technical spec with Anthropic's doc-coauthoring skill from the anthropics/skills GitHub repository, in a setup where both artifacts and sub-agents are available. The steps below are what the skill instructs Claude to do.

Throughout, the draft is kept as an artifact under fixed rules: `create_file` for drafting full sections, `str_replace` for all edits, and a link to the artifact after every change. When Claude brainstorms options for the technical approach, the list stays in the conversation and is never made into an artifact.

Finishing the fourth of five sections reaches the 80%+ threshold. Claude announces that it will re-read the entire spec, then reports on flow and consistency across sections, redundancy or contradictions, "slop" or generic filler, and whether every sentence carries weight.

With the fifth section drafted and refined, Claude reviews the complete spec once more for overall coherence, flow and completeness and gives any final suggestions. It asks whether the engineer wants to refine anything else or move to Reader Testing, the stage in which a fresh Claude instance, called Reader Claude, is questioned about the document.

Because sub-agents are available, as they are in Claude Code, Claude performs the test without involving the engineer. It generates 5-10 questions that readers would realistically ask. For each one it invokes a sub-agent with just the spec's content and that question, then summarizes what Reader Claude got right or wrong. Another sub-agent call checks for ambiguity, false assumptions and contradictions. If that check finds, say, two sections that disagree, Claude lists the issue and loops back to refinement for the sections concerned.